**Q: What entry formats does `builtinBrowserClientCertificateHosts` take? We need an IPv6 host and a short intranet name, and there's a TLS-inspecting proxy in the path.**

This Claude Desktop on 3P (third-party deployments) key, which lists sites that get a client certificate in the built-in browser and preview panes, uses the `allowedEgressHosts` format: `host`, `host:port`, or `*.example.com`, which matches subdomains only. Put an IPv6 address in brackets. A single-label name such as `intranet` is matched exactly, and a bare `*` admits every site.

```json
{
  "builtinBrowserClientCertificateHosts": [
    "intranet",
    "[2001:db8::5]",
    "*.example.com"
  ]
}
```

If the proxy asks for a certificate in a site's place, list the site and not the proxy. Deliver the key through machine-wide device management, the only channel that can set it.